The Common Failures table of the pitch-deck skill, in the Pitch Agent plugin of Anthropic's financial-services GitHub repository, covers three finishing problems on populated PowerPoint slides. Text arrows such as → and ⟹ should be replaced with PowerPoint shape objects. Any remaining `[brackets]` left over from the template should be searched for and every placeholder replaced. A missing logo should be taken from the task files, and when none has been provided, Claude is to flag that to the user.